The service that screens Claude prompts for Owen's company suddenly stopped receiving traffic overnight. As the on-call platform engineer, he wants to know whether a teammate edited the setup or removed it entirely.

That screening is Inference hooks, which sends prompts, responses and files or their details to an organization's endpoint and waits for a verdict. The Compliance API's activity feed tracks its configuration with two types. `inference_hooks_config_updated` records that the organization's configuration was created or updated, and `inference_hooks_config_deleted` records that it was removed.

```http
GET /v1/compliance/activities?activity_types[]=inference_hooks_config_updated&activity_types[]=inference_hooks_config_deleted
```

Creation and later edits share the first type, so Owen should not search for a separate creation event under these names. Both types include an `actor` field that shows who made the change.